`ant apply`, the `ant` CLI command that syncs Claude Managed Agents definition files, should receive the exact files meant for syncing. It should never be given `.` or a directory. A directory argument is walked, and whatever else in the repository looks like a resource is created too. A Claude Code plugin's `agents/*.md` and `skills/*/SKILL.md` files are examples of content picked up this way. The safe form lists each file:

```sh
ant apply agents/<name>.md environments/<name>.yaml
```